Which notification address did the team set up first? Olu, who maintains the back end for a regional bookstore chain, wants that answer at the top of a list he pulls through Terraform. His current list begins with the latest addition.

That ordering is the default. The Anthropic Terraform provider's `anthropic_beta_organization_webhooks` data source sorts webhook endpoints by `created_at`, the time each was created, and its optional `order` argument defaults to `desc`, newest first. The argument accepts two values, "asc" and "desc". Choosing "asc" reverses the sort so that the oldest endpoint leads:

```hcl
data "anthropic_beta_organization_webhooks" "oldest_first" {
  order = "asc"
}
```

The sort key is the creation time, not `updated_at`, so a recent change to an old endpoint does not move it in the list. The provider is in public beta.